Staleness and size are two different context problems for a Claude API agent that runs for many turns. A transcript cluttered with old tool results and completed thinking needs pruning, and the pattern that clears those items at configurable thresholds, without summarizing, is context editing. A conversation headed for the context window limit, or past it, needs its earlier part condensed, and the pattern that replaces that length with a summary is compaction.